**Q: Our setup checklist says everyone has to install Claude Code first and then add the Agent SDK on top. That's always required, right?**

Not for most installs. Both the TypeScript and the Python versions of the Claude Agent SDK, the package for embedding Claude Code's agent loop in your own application, bundle a native Claude Code binary. Installing the SDK therefore usually brings what the agent needs, with no separate Claude Code install. There is an exception: some installs do still need Claude Code installed separately. The Agent SDK quickstart has an install note that identifies those cases, so check your environment against it before you remove the step from the checklist.